**Token counts for a turn that summarizes first**

Aisha logs prompt size per turn for a long-running sales coaching chat. On the turn where the history was condensed, she wants to see both how big the prompt got and what the answer actually read.

On the Claude API, a request that compacts before it answers, as with threshold compaction (beta `compact-2026-01-12`), makes two passes. Compaction is the step that replaces earlier turns with a summary. The response's `usage.iterations` lists the token usage of each pass. In the Python SDK, with `m` as the returned message, she can fall back to the plain `usage` when there are no iterations:

```python
passes = getattr(m.usage, "iterations", None) or [m.usage]
last = passes[-1]
```

For the peak prompt size, Aisha totals input, cache read and cache write tokens per pass and takes the largest. She reads the cache figures from the last pass.